**A 0-5 score for uncommitted changes**

A number from 0 to 5 is how risk is rated when a pre-commit diff is checked against PagerDuty incident history. The number does not arrive alone. Incident context, structural risk signals and actionable recommendations accompany it, and together they form one structured risk assessment. This is the output of PagerDuty's plugin called PagerDuty Pre-Commit Risk Score.